**Worked example: checking whether a Claude Academy course fits a developer's project**

Priya maintains an app that sends Claude manuals and search results and shows the answers to users. She is considering the Claude Academy course on giving Claude the right context and tests it against four points.

**Her API.** Priya's app uses the Messages API, where the developer writes every request and, if an agent is involved, the agent loop (the cycle of requests and tool calls). The course's lessons are built on the Messages API, so they match her setup.

**Her goals.** She wants to pick better material to send, understand how many tokens it consumes, and keep it within the context window, the space that holds what Claude receives. The course teaches all three: choosing the right files and search results, knowing their token cost, and fitting them inside the window.

**Her users.** They ask how they can confirm an answer. Citations, references from an answer back to supplied material, address this: with citations on, users can check what Claude says against the manuals that her app provided.

**Her background.** Priya made her first request to Claude long ago, which satisfies the basic prerequisite. She reads Python but rarely writes it, and that is sufficient, since the course's Python code only needs to be read. She has not worked with tool calls or the agent loop, which the agent lessons assume.

**Result.** The course fits her project. Before the agent lessons, she takes Claude Platform 101, which teaches tool calls and the agent loop.